One version number, 3.0.0, covers a Java build's move to Claude API version `2026-10-21`. It is the earliest release of the Java SDK artifact `com.anthropic:anthropic-java` on that API version, and it is also the matching release of the companion artifacts. Whichever of `anthropic-java-aws`, `anthropic-java-bedrock`, `anthropic-java-foundry`, `anthropic-java-google-cloud`, `anthropic-java-mcp`, and `anthropic-java-vertex` the build includes should be raised to 3.0.0 together with the main artifact. Through Amazon Bedrock, `2026-10-21` is available for Claude 4.7 and later models only.